**Q: We already set `forceLoginMethod` and `forceLoginOrgUUID` in Claude Code's managed settings. That covers the desktop app's Code tab too, right?**

Not completely. With those keys only in Claude Code's managed settings, a developer who already uses a Claude API key or a Claude Console account in Claude Desktop can carry on running Code tab sessions with it. To make developers sign in with your claude.ai organization, deploy `forceLoginOrgUUID` with your organization ID in the Claude Desktop policy as well; on Windows, put it in `HKLM`. The key needs Claude Desktop v1.2581.0 or later. At the app's next launch, Desktop stops using the developer's API key or Console account. The exception is a policy that itself selects the Claude API.